**Checking my understanding before I try Anthropic's clinical-note-extract skill: if a note never mentions a variable I asked for, I get an empty value back and not a plausible guess. Correct?**

Correct. In clinical-note-extract, a skill in Anthropic's experimental Claude for Healthcare plugin, absent values are explicit nulls with a reason, which its README describes as "never guesses." The reason travels in a field called `null_reason`.

The input is one or more clinical notes plus a schema, meaning the list of variables to extract. The output is one record per note. Each field in that record carries its value and the verbatim source span, the exact words in the note that the value came from. Fields that describe findings also carry an assertion on three axes: `presence`, `temporality` and `experiencer`.